Showing what a Claude Managed Agents agent says while its session runs means picking agent messages out of the event stream and writing their text blocks to the console. In the Anthropic Java SDK, the steps are to test the event kind, walk the message's content blocks, and print those with text present. The test is `isAgentMessage()`, and the content is reached by `asAgentMessage().content()`. Looping directly over the stream needs SDK 3.3.0 or later.

```java
try (var stream = client.beta().sessions().events().streamStreaming(session.id())) {
    for (var event : stream) {
        if (event.isAgentMessage()) {
            event.asAgentMessage().content().forEach(block -> block.text().ifPresent(textBlock -> System.out.print(textBlock.text())));
        } else if (event.isSessionStatusTerminated()) {
            break;
        }
    }
}
```